Eligibility for programmatic tool calling on Claude Platform is marked "Not eligible" in both data handling categories: zero data retention (ZDR) and HIPAA. Programmatic tool calling is the feature where Claude writes code in a code execution container and that code calls your tools, avoiding a model round trip per call. A workload that depends on ZDR or on HIPAA coverage cannot rely on the feature, and it should not be assumed to fall under either arrangement. Container data is kept for up to 30 days.